**Q: New developer here. My company doesn't allow API keys, and a teammate told me I can still get into Claude Code using just my Console account, without creating a key first. Is she right?**

She is right. If your organization doesn't allow API keys, developers can sign in to Claude Code with their Console account. To do it, run this command in Claude Code:

```
/login
```

Signing in this way means that no one has to create an API key first. Anthropic announced the option in the changelog entry "Organizations can curate Claude Code's model list and show contracted prices," and described it specifically for organizations that don't allow API keys, which is the situation at your company.